A music retailer runs several Claude workloads. The newest is a guitar-setup chat assistant whose conversations get long, and its engineer wants to send only the latest messages on each turn. A colleague objects that switching this on might change how Claude Platform treats data for everything else the company calls.

It does not. The feature is message threads, in beta, used by sending `/v1/messages` requests with `thread` and the beta header `message-threads-2026-08-12`. Message threads themselves are not eligible for zero data retention (ZDR): a thread's contents sit in memory, encrypted under a server-managed key, for no more than 1 hour after last use. Using threads, however, does not affect a developer's use of other ZDR eligible features.

The engineer can therefore add `thread` to the chat assistant's requests and leave the retailer's other integrations as they are.